A hotel group drafts replies to guest reviews with the Claude API. Its developer has been testing model and effort combinations in whatever order seems interesting, and eval spend keeps growing without a clear winner.

The model × effort cost walk replaces that wandering with two moves over a grid of cells, where rows are model tiers and effort rises to the right. When a cell clears the pre-registered quality floor, it is recorded as the incumbent, its cost becomes c*, and the walk steps down one tier. When a cell fails, the walk steps right to higher effort on the same tier. After the first incumbent exists, both moves enter only cells projected to cost less than c*. So if the review-reply tool passes at its entry cell, the next run is the tier below, provided that its projected cost is under c*.